**Seeing the stop reason instead of a bare parsing failure**

To know why a structured outputs response couldn't be parsed, call `client.messages.create()` and inspect `stop_reason` before parsing. The alternative helpers, `client.messages.parse()` and stream helpers with an output format, fail on cut-short JSON with an error that omits the stop reason: `pydantic.ValidationError` in Python, `AnthropicError` in TypeScript. If you keep those Claude SDK helpers, catch that error. It can occur on models later than Claude 5.5 when a response ends with `schema_enforcement_failed`.